**`#141413` shows up twice in the Claude button colors. Copy-paste error?**

Both occurrences are correct. In the design shared by the Claude sign-in and Linked billing buttons (Claude Platform OAuth, beta), `#141413` is the color of the words on the light button and the background of the dark button:

```css
.claude-button      { --claude-button-text: #141413; }
.claude-button-dark { --claude-button-fill: #141413; }
```

The reuse stops there, so the two versions aren't a simple swap. The light button's background is `#FFFFFF`, while the dark button's text is `#FAF9F5`. When you record the palette, list `#141413` under two roles, light text and dark background, and keep the white background and the off-white text as separate values.